# HCPCS Level II and CPT connectors compared in the procedure-coding skill

The procedure-coding skill in Anthropic's experimental Claude for Healthcare plugin (GitHub repository anthropics/healthcare) assigns codes from two procedure code sets, HCPCS Level II and CPT. Each set has its own connector, which gives the skill tools for searching and looking up codes. The two connectors are treated differently.

| | HCPCS Level II | CPT |
|---|---|---|
| Connector | `hcpcs_codes` | `cpt_codes` |
| Status | Required for Level II coding | Optional, used if one is configured |
| Tools | `search_codes`, `lookup_code`, `validate_code`, `list_codes` | `cpt_search_codes`, `cpt_lookup_code` |
| Number of tools | Four | Two |

**HCPCS Level II.** The `hcpcs_codes` connector is an MCP (Model Context Protocol) connector, and Level II coding depends on it. The skill's README says that the skill will not propose Level II codes from memory.

**CPT.** The `cpt_codes` connector is something the skill uses only when it has been configured. Licensing shapes this side: CPT descriptors are licensed by the AMA (American Medical Association), and for that reason neither the skill nor its connector ships with any CPT data by default.

The tool names follow different patterns. Both CPT tools begin with the prefix `cpt_`, while the four HCPCS tools have no code-set prefix. A search tool and a lookup tool are listed for each connector, but `validate_code` and `list_codes` are listed only for `hcpcs_codes`.

Whichever connector is involved, the plugin is not validated for clinical use and should not drive patient-care or coverage decisions without qualified human review.